# Four assumptions about Compliance API credentials that do not hold

**"A request without a key gets a 401."** On the Claude Compliance API it generally gets a 404, described as Request not authenticated. The same happens when the key is neither a Compliance Access Key (`sk-ant-api01-...`) nor an Admin API key (`sk-ant-admin01-...`). The organization settings and Security posture endpoints are the only ones exempt from this 404 behavior. A client that treats every 404 as a deleted resource can therefore misread a missing credential.

**"A 401 always means the API key is bad."** One kind of request can get a 401 with no key involved. A flagged message read that sends an access token needs no key, and it returns a 401 when the token is invalid, expired or revoked.

**"Every key eventually expires, or none does."** The two types differ. Compliance Access Keys are not created with an expiration date. A Console Admin API key can have one, and after it passes the Compliance API answers 401 with `API key has expired.` The fix is to create a new key.

**"A 403 is always a missing scope."** Scope, meaning the permissions a key carries, is the standard cause, but two cases depart from it. On the Safety Cases API, a 403 from reading a flagged message can have other causes and other messages. For a project in the new projects experience, organization settings can refuse a project or file delete with a 403 that has nothing to do with scope. That response usually carries an error code, which the API places in `error.details.error_code`.